After a month of customer calls, a designer named Lucía had a stack of interview transcripts, a survey export and a pile of support tickets, and no clear picture of what users had in common.

Anthropic's Product Management plugin handles this with `/synthesize-research`. The command turns interview notes, survey data and support tickets into structured insights. It identifies themes, builds personas, and surfaces opportunity areas with supporting evidence. The plugin's example workflow shows three ways to hand over the material:

```
You: /synthesize-research
Claude: What research do you want to synthesize? You can paste interview notes, upload files, or I can pull from connected sources.
```

Lucía could paste her transcripts, upload the survey file, or have research pulled from a connected source. In the example, the user pastes 8 interview transcripts and receives a synthesis with key findings, personas, opportunity areas and evidence.